# Version notes: four Claude Code error behaviors that changed

Machines on different Claude Code versions can react differently to the same failure. Three of these changes concern auto mode, in which a classifier model decides on actions, and one concerns cut-off responses.

**v2.1.216, expired logins.** Earlier versions failed each classifier request when the OAuth token had expired or been rotated by another session, and auto mode denied every checked action until a refresh happened. Claude Code now refreshes the token and retries the request one time.

**v2.1.225, safety-check refusals.** An API safety check that is separate from auto mode can block a classifier request because of earlier conversation content. These refusals used to count toward auto mode's pause thresholds and returned the rejection message of a genuine classifier block. They no longer count.

**v2.1.246, cut-off turns in non-interactive sessions.** `-p` runs, Agent SDK runs and cloud sessions once ended a turn with `The response above may be incomplete` at the first cut-off. Now a main-conversation response that has text but no tool calls continues from its partial output, and the notice waits until Claude Code has used up those continuations.

**v2.1.296, how an unavailable classifier looks.** The `temporarily unavailable` message previously appeared as a red error. Interactive sessions now show a dim `Not run · auto mode's check had no usable answer` row under the tool call, and `Ctrl+O` reveals the message in the transcript viewer. That row can also replace a message saying the server gave no verdict or, outside a remote session, one beginning `Auto mode could not evaluate`.